To accept MCP hosts whose `client_id` is an HTTPS URL, a server fetches that URL during authorization and validates the client metadata it gets back. It also has to check bearer tokens on requests arriving at `/mcp`. Two documents make the capability discoverable: RFC 8414 authorization server metadata at `/.well-known/oauth-authorization-server`, which sets `client_id_metadata_document_supported: true`, and an MCP protected-resource metadata document pointing to it. These are the four server duties that the auth reference in Anthropic's mcp-server-dev plugin lists for CIMD, the Client ID Metadata Document approach.